A developer running a language-tutoring app keeps a browser tab open on the Claude Console, copying the team's throughput ceilings into a spreadsheet by hand every Monday. She wants a script to do the job.

The Rate Limits API fits. It belongs to the Claude Admin API and gives code access to the rate limits configured for an organization and for its workspaces. What it returns is the same information that the Rate limits page in the Claude Console displays, so her spreadsheet loses nothing by switching. The API also writes: it can set a workspace's rate limits and clear them again.

With Admin API credentials, her Python script starts like this:

```python
client = anthropic.Anthropic()

rate_limits = client.organization.rate_limits.list()
```